# Five Zoom Apps SDK Error Codes Compared

The Zoom plugin in Anthropic's knowledge-work-plugins repository lists five common error codes that `config()` and other Zoom Apps SDK calls return. They differ in what they mean and in where the repair is made.

| Code | What it means | What to do |
|---|---|---|
| `NOT_CONFIGURED` | `config()` has not been called yet | Call `config()` ahead of every other SDK method |
| `PERMISSION_DENIED` | A capability or scope is missing | Add it to the `config()` capabilities and also to the Marketplace scopes |
| `INVALID_PARAMETERS` | An argument has the wrong format | Look up the correct parameter shape in the API docs |
| `NOT_SUPPORTED` | The API is unavailable in this context | Check the running context and `unsupportedApis` |
| `INTERNAL_ERROR` | The SDK failed internally | Retry, and check the Zoom client version |

`PERMISSION_DENIED` needs a change in two places, the app's code and the Zoom Marketplace. Two related symptoms each point to one of those places. An API call that fails silently indicates a missing OAuth scope, which is added in Marketplace > Scopes tab. A failing `runRenderingContext` indicates a missing capability, fixed by adding `'runRenderingContext'` to the capabilities in `config()`.

The advice for `NOT_SUPPORTED` mentions `unsupportedApis`, a field on the result of `config()`. When an API that the app needs appears there, the user's Zoom client is old and the user has to update it. Missing Collaborate or Layers APIs have two possible causes: host privileges, or a client/version mismatch. For those, the plugin's guide says to check `unsupportedApis` together with `clientVersion`, to confirm that the required features are enabled in Marketplace, and to test as the meeting host where that is required.